**My Windows PC installed the October 2026 Office update, and afterward my old chats and the skills I'd uploaded had vanished from the Claude add-in. Was that just me?**

It wasn't only you. Following the September and October 2026 Microsoft 365 updates on Windows, some users found their chat history and uploaded skills missing from the Claude add-in for Microsoft 365. The problem was reported for some users rather than everyone. Anthropic said that it was working with Microsoft to solve the issue, and in the meantime it pointed affected people to guidance on what they and their IT team could do.